**Q: I assumed the test kit starts a session for me, the way Claude Code does when I launch it. So why does my mod act as if its startup hook never ran under `claude plugin test`?**

A: The hook really didn't run. In a Claude Code mod test, the `session.start` event doesn't fire by itself. Each test begins with your mod's module freshly loaded and none of its hooks called, so module-level variables hold their initial values. If another hook depends on something that your `session.start` hook sets up, the test has to fire `session.start` first by calling `$.session.start` on the test's own `$`, the object that acts as Claude Code. Because every test starts fresh, do this in each test that needs the setup.